In Claude Managed Agents, `web_fetch` became subject to organization-level domain rules on October 20, 2026. Those rules were the web fetch domain restrictions set on the Capabilities page of the Claude Console. A URL had to pass two checks: the organization's list, and the `allowed_domains` or `blocked_domains` list on the agent's own `web_fetch` tool. A URL reached by a redirect faced both checks as well.